**Q: Can copy-editing make a Clinical Trial Forecast report longer? By how much?**

Yes, within a limit. The style guide of Anthropic's Clinical Trial Forecast skill (`prompts/STYLE_GUIDE.md` in the `anthropics/life-sciences` repository) allows the copy-edit pass to lengthen a part of the report by up to 10%. The allowance has a condition: it applies when that extra length is what splitting sentences costs. The same guide sets sentence limits that can call for such splitting, including no sentence over 30 words and one idea per sentence.